**Scope of the "couldn't be loaded" message**

"This attestation may have a comment that couldn't be loaded." is a message on the Security posture page in claude.ai. When it occurs, it appears on every attestation, whether or not that attestation has a comment. The message does not depend on the member's role, so an Owner might get it too. Reloading the page and trying again is the first step.